`zoomapp:inmeeting` is the OAuth scope that the zoom-apps-sdk skill, in the partner-built Zoom plugin of Anthropic's knowledge-work-plugins repository, lists as required for eight Zoom Apps SDK capabilities: `getMeetingContext`, `getUserContext`, `shareApp`, `openUrl`, `sendAppInvitation`, `runRenderingContext`, `authorize` and `getMeetingParticipants`. A capability is an SDK API that the app requests, and the skill says capabilities need matching OAuth scopes enabled in Zoom Marketplace.